Sales, projects, resourcing, time tracking, budgeting and invoicing are six parts of running an agency, and one platform with a connector on the Claude marketplace says it joins all of them in a single place. That platform is Productive, which its own marketplace listing categorizes as an agency management platform.